`anthropic.Anthropic()`, called with no arguments, builds a Claude API client in the Anthropic Python SDK that finds its own credentials in the environment. It can use the `ANTHROPIC_API_KEY` variable, the `ANTHROPIC_AUTH_TOKEN` variable, or a profile created by `ant auth login`. For local development this is the preferred form, and a key should not be hardcoded.

```python
import anthropic

client = anthropic.Anthropic()
```